**When the brief cannot be delivered**

If the morning brief fails to reach its destination, the agent leaves the rest of its state store untouched on purpose, in line with a design that confirms the post before recording anything. The outcome is visible in the run record, which `scripts/run.sh` prints. In the Daily brief quickstart from anthropics/claude-quickstarts, which runs on Claude Managed Agents, such a record is marked `status: held`.